Server-side refusal fallback, enabled by the beta `fallbacks` parameter in the Claude API, re-runs a declined request on a fallback model within one call, and each part has its own billing. A decline that happens mid-stream is billed at normal rates. The rescue, meaning the fallback model's run, is billed at that model's own rates, and cache repricing is applied automatically. With `claude-fable-5-2` falling back to `claude-opus-4-8`, the rescue uses `claude-opus-4-8` rates.